# How to connect Claude to a GitHub MCP toolset URL

GitHub runs a remote MCP (Model Context Protocol) server that you can add to Claude as a custom connector. Check your URL first. With the base URL, `https://api.githubcopilot.com/mcp/`, there is no OAuth client to register, because people sign in through a client that Anthropic has already registered with GitHub. The steps here are for a toolset URL such as `https://api.githubcopilot.com/mcp/x/issues`, or a GitHub MCP server URL that ends in `/readonly`. Those URLs need a GitHub App of your own.

1. Open GitHub's developer settings for your account or organization and register a GitHub App. Set its callback URL to:

   ```
   https://claude.ai/api/mcp/auth_callback
   ```

2. Generate a client secret for the App. Copy the secret and the client ID.
3. Install the App on every GitHub organization or account whose repositories people need to reach. An organization install has to be approved by one of that organization's admins.
4. In Claude's **Add custom connector** dialog, find **OAuth client**, the setting that determines how Claude identifies itself to the authorization server. It is visible unless **API key** or **No sign-in** is chosen.
5. Select **Your own OAuth client** (labeled **Use your own OAuth client** in some forms of the dialog) and enter both the client ID and the client secret.

The general rule for your own OAuth client is to enter the client ID you registered and leave the secret empty unless the authorization server requires it. GitHub is a case that requires it: it issues no token without the secret, so a connector saved with a client ID alone fails when people sign in.